Three proposals for a first AI agent sit on the desk of an innovation lead at an investment firm. One would help analysts research stocks, one would answer basic client questions, and one would plug into the systems that handle trades. He can fund only one.

Anthropic's financial services guide to building autonomous AI agents addresses this choice in Phase 1 of its roadmap, which is about proving value with a pilot. Its advice is to "choose a painful but contained problem." It says equity research support and tier-1 customer inquiries work well, and it recommends avoiding anything that touches core trading systems initially.

By that advice, either of the first two proposals suits the pilot. The trading integration is the one to leave out at the start.